For row 10 of the decision table in the Compliance API's daily Security posture check, the placeholder is constructed from the endpoint's response entry and marked as having no activity. Row 10 means the response shows an attestation that your stored Activity Feed activities do not match. When you consult the decision table afterward, treat the placeholder as an `attested` activity at the entry's `attested_at`, with whichever value pairs with its `status`, if there is one. For example, `attested_completed` pairs with `completed`.